# Decision guide: `serveStdio` or `server.connect` for a TypeScript MCP server

A Model Context Protocol (MCP) server written with the TypeScript MCP SDK can be started over stdio in two ways that both compile. They differ in which clients they can answer. Two kinds of client matter: those on protocol revision 2026-07-28, and 2025-era clients that open a connection with the `initialize` handshake.

| Way to start the server | 2026-07-28 clients | 2025-era clients |
|---|---|---|
| `serveStdio(buildServer, { ... })` | Served | Served |
| `server.connect(new StdioServerTransport())` | Not served | Served |

**Pick `serveStdio` when any client may speak 2026-07-28.** It negotiates the protocol revision separately with each client, so a single server covers both generations. Its first argument is a factory, a function that builds an `McpServer` with the tools registered on it. Its second argument is an options object, which here holds an error callback:

```typescript
// One factory serves both protocol eras.
serveStdio(buildServer, {
  onerror: (error) => {
    console.error("Weather MCP Server error:", error);
  },
});
console.error("Weather MCP Server running on stdio");
```

Note that `buildServer` is handed over without parentheses: `serveStdio` receives the function itself, not a server instance. The log lines go through `console.error` because writing to stdout corrupts the JSON-RPC messages of a stdio server.

**Know what hand wiring costs.** Connecting an instance directly to `StdioServerTransport` raises no compile error, so a successful build says nothing about compatibility. A server launched by that route is limited to 2025-era clients.